A header-only environment-variable credential in a Claude Managed Agents vault can be created over the API by naming just the header, because a boolean missing from a supplied object resolves to `false`. A credential that substitutes its secret into headers and bodies alike results from sending no such object at all. Both outcomes come from how the create call treats `injection_location`: `{"header": true}` leaves `body` off, while an absent field turns both on.